**Q: We're about to integrate a payments API and haven't written any code yet. What should I ask Claude first?**

Ask which scenarios trigger timeouts, rate limiting or authentication failures. That is the recommendation in Anthropic's "How to integrate APIs seamlessly" (October 2025), which suggests putting such questions to Claude.ai before implementation. Its example prompt:

```
What could break with this payment API during high traffic? Include rate limiting and timeout scenarios.
```

Anthropic says Claude responds by outlining common culprits such as token expiration windows, connection pooling limits and idempotency requirements (idempotency means that repeating a request has the same effect as sending it once). The intended result is a focused list of issues to prevent.